# Worked example: checking Claude Desktop versions against Claude for Government settings

An admin plans to use four Claude for Government features. Most devices run Claude Desktop 2.110.0. Each feature has its own minimum version.

| Feature | Location | Added in release | Claude Desktop version |
|---|---|---|---|
| **Check for updates on releases.claude.com** | Config > Compliance and telemetry | 2026.10.22.1 | 1.26832.0 or later |
| `People.Read`, `Team.ReadBasic.All`, `Channel.ReadBasic.All` | Microsoft 365 connector's **Read access** list, Config > Integrations | 2026.09.30.1 | 1.32885.1 or later |
| New home screen with **Chat only** | **Claude Desktop home**, Config pages | 2026.10.21.1 | 2.2553.0 or later |
| **Show the Claude for Government Web import banner** | Config > Appearance | 2026.09.24.2 | 2.9939.2 or later |

Version 2.110.0 meets the first two rows. The update setting, meant for networks that block `api.anthropic.com` and off by default, can be enabled now. The three permissions also work, letting Claude search for people and list a member's teams and channels.

The last two rows call for an update. **Chat only** gives members Chat without Advanced file analysis or Cowork, and its new home screen needs 2.2553.0. The banner, which invites members to bring over their chats and projects, applies to organizations linked to Claude for Government Web and needs 2.9939.2.

One more threshold matters. Release 2026.09.30.1 allowed the banner to return a few days after a member skips it, until they import or have skipped it a few times. That behavior needs 2.16120.0 or later, so the admin targets that version to cover everything.